**Verifying an S3 bucket setup from a Python script**

A script can ask Anthropic to verify your bucket without opening the Claude Console's test. For Enterprise Frontier Safeguards (beta) on Amazon S3, the verification covers the bucket, the bucket's KMS key, and the roles for Sealed Safety Data, and it happens during the request itself. You send no body and pass only the ID of the External Storage, Anthropic's record of the bucket. A status of `available` in the response signals that everything passed and attaching can begin. The Admin API call is `activate`:

```python
import anthropic

client = anthropic.Anthropic()

storage = client.beta.organization.external_storage.activate(
    "estrg_01SDCCSbTxrXDpWc1phhtcfK"
)

if storage.status.type == "available":
    print("ready to attach")
```